**Q: Python Agent SDK run finished. Where do I get session id, cost, turn count and the JSON answer?**

All of them are on the final `ResultMessage`. The Claude Cookbook's scheduled repository reviewer recipe copies six fields from it into its own `RunOutcome` dataclass: `session_id`, `subtype`, `num_turns`, `total_cost_usd`, `permission_denials` and `structured_output`.

```python
case ResultMessage() as result:
    outcome.session_id = result.session_id
    outcome.subtype = result.subtype
    outcome.num_turns = result.num_turns
    outcome.total_cost_usd = result.total_cost_usd
    outcome.denials = len(result.permission_denials or [])
    if isinstance(result.structured_output, dict):
        outcome.payload = result.structured_output
```

Two guards are worth copying. Denials are counted with `or []`, so a missing list counts as zero. The `structured_output` value, which is the reply shaped by the `output_format` JSON schema, becomes the payload only when it is a dict. Otherwise the payload keeps its default, an empty dict.